Anthropic's Claude Cowork product guide has a tip for cases where the research folder handed to Claude Cowork is large: ask it to share its plan before it dives in. The stated reason is that seeing the plan first lets the user correct course early. The tip belongs to the guide's use case on turning a messy folder of articles, PDFs, screenshots and notes into a synthesized brief.